A university lab lets students run a data-cleaning agent built with the Claude Agent SDK. The maintainer wants hard limits on helper agents and spending, because a polite request in the prompt guarantees nothing.

Claude Opus 5 delegates to subagents (helper agents it launches) more readily than prior models, and Claude Code and the Claude Agent SDK provide deterministic caps for this:

- the `CLAUDE_CODE_MAX_SUBAGENT_SPAWN_DEPTH` environment variable, for depth
- the `CLAUDE_CODE_MAX_CONCURRENT_SUBAGENTS` environment variable, for concurrency
- the SDK's `max_budget_usd` option for spend, named `maxBudgetUsd` in TypeScript

Version matters here. Older releases of Claude Code don't have these caps, so the maintainer should update Claude Code, along with any pinned SDK version in the lab's dependency file, before pointing the harness at Claude Opus 5.